**Q: I assume Cognition's engineers spent weeks arguing over whether Claude Fable 5 was really as good as its benchmark result. Did they?**

Not this time. Weeks of argument is the usual pattern at Cognition: after a benchmark jump, engineers debate whether the model is actually better in practice. The team did begin with suspicion when it saw Claude Fable 5's score on Frontier Code, Cognition's own coding benchmark. The first reaction was, "Is there a bug? This can't be true." But the dogfooding, meaning Cognition's internal hands-on use of the model, agreed with the numbers. Silas Alberti, Cognition's SVP of Research, said, "It was kind of a shocker, honestly."